Insurance brokers use a policy-comparison assistant whose Claude calls go through Amazon Bedrock, with each brokerage registered in the vendor's organization on Claude Platform on AWS. A new edition of the assistant will run on Microsoft Foundry, and the team plans to register its customers in the same place.

That plan doesn't carry over. These registrations are user profiles, which attribute requests to end customers, and neither Bedrock, Vertex AI nor Foundry has endpoints for creating them. Claude Platform on AWS is an alternative home for profiles only for Bedrock and Vertex AI traffic. Profiles for Foundry are created in a Claude API organization.

The team therefore creates the Foundry edition's profiles there and links the organization holding its Foundry resource before sending an ID. It also checks how its Foundry deployments are hosted, because attribution on Foundry is limited to deployments hosted on Anthropic.